A travel-deals site's nightly hotel comparison takes too long. The timestamps show a wide gap before the last stage, and the developer is ready to rewrite his client code to close it.

The comparison is a dynamic workflow run in Claude Managed Agents (beta), following a plan of phases that the agent wrote. Event timings show when each phase and thread ran, but not what the workflow made them wait for. To improve a past run's quality, cost or speed, he should read the workflow that run used before editing the agent or his code, even when the timings look conclusive.

He starts with the free evidence: `workflow_run.created`, each thread's first input and each workflow-defined agent's `system`. With no run open, he then asks the agent to print the workflow, a paid turn that yields the agent's own copy.